A team at an online bookshop is turning on a "you might also like" panel supplied by a vendor. The product owner says that since they built no model themselves, there is no AI to review.

The Eight-Category Launch Review Framework in Anthropic's `product-legal` plugin (anthropics/claude-for-legal) casts a wider net. Its AI governance category covers third-party models, internally built models, AI-powered vendor features, automated scoring or classification, generative content, recommendations and predictions. It is auto-skipped only when no AI component is detected.

Four key questions follow. Does this use AI in any form? Is the use case in the registry? Is an AI impact assessment done? Have vendor AI terms been reviewed?

The framework also calls for researching the AI governance regimes for the affected users' jurisdictions and the use case type, noting that AI-specific rules are evolving and vary substantially by region and sector.